The per-case record in `/claude-api hillclimb`, the flow that tunes a Claude-powered app against a fixed eval, has four required parts on every run: the full transcript, `model`, `usage` and the grade dict. One constraint links the transcript to the grade. Both must originate in the same model call. Running the model a second time to collect a transcript is ruled out, because the grade would then describe a different sample than the text being read.